**Q:** Our tag key is `department`. Which parts of the cost request do I change to get a month of spend per claude.ai project with the Python SDK?

**A:** Change only the tag key, and keep `claude_project` exactly as written. With the key `cost_code`, November's request to the Usage and Cost Analytics API (beta, Claude Enterprise only) is:

```python
import anthropic

client = anthropic.Anthropic()

rows = client.beta.organization.analytics.cost.list(
    starting_at="2026-11-01T00:00:00Z",
    ending_at="2026-12-01T00:00:00Z",
    group_by=["claude_project_id", "tags.claude_project[cost_code]"],
    limit=1000,
)
```

For you, the second group-by value becomes `"tags.claude_project[department]"`. For another month, change both dates. The client reads your Analytics API key, which needs the `read:analytics` scope, from the `ANTHROPIC_API_KEY` environment variable. Use the latest SDK version.